**Q: We run a sizable MCP server and can't add task support to everything at once. Was the tasks design all-or-nothing?**

No. In SEP-1686 (Tasks), the MCP proposal created 2025-10-20, each server decides which of its requests support task augmentation, meaning the call-now, fetch-later handling triggered by task metadata. When a request arrives with task metadata and the server doesn't support tasks for that request type, the server ignores the metadata and processes the request normally.

That behavior permits an incremental rollout: start with high-value operations and expand over time based on actual usage. In this design, making those choices requires neither protocol changes nor version negotiation.

One caveat applies. SEP-1686 is a historical record of the experimental tasks feature in the `2025-11-25` specification and doesn't reflect later changes; the current specification is authoritative.